# Naming patterns in the Claude Platform on AWS SDK clients

The beta SDK clients for Claude Platform on AWS accept the same credential options in every language: an API key, an explicit AWS key pair, and a named AWS profile. The spellings are easier to remember as families.

**Snake case: Python and Ruby.** Both use `api_key`, `aws_access_key` and `aws_profile`. They part ways on the secret, which Python calls `aws_secret_key` and Ruby calls `aws_secret_access_key`. Ruby's class is `Anthropic::AWSClient`, from `gem install anthropic aws-sdk-core`.

**Camel case: TypeScript and PHP.** These share `apiKey`, `awsAccessKey`, `awsSecretAccessKey` and `awsProfile`. TypeScript's `AnthropicAws` comes from `npm install @anthropic-ai/aws-sdk`, and PHP's `Anthropic\Aws\Client` from `composer require anthropic-ai/sdk aws/aws-sdk-php`.

**Camel-case methods: Java.** The same words appear as `.apiKey()`, `.awsAccessKey()`, `.awsSecretAccessKey()` and `.awsProfile()`.

**Capitalized acronyms: Go.** The options are `APIKey`, `AWSAccessKey`, `AWSSecretAccessKey` and `AWSProfile`. The client is created by `anthropicaws.NewClient()` after `go get github.com/anthropics/anthropic-sdk-go/v2/aws`.

**An options type: C#.** `AnthropicAwsClient`, installed with `dotnet add package Anthropic.Aws`, is configured through `AwsClientOptions.ApiKey`, `AwsClientOptions.AwsAccessKey`, `AwsClientOptions.AwsSecretAccessKey` and `AwsClientOptions.AwsProfile`.

**The `Auth` type: Rust.** For `aws::Client`, a key is `Auth::ApiKey` and a profile is `Auth::Profile`, while the key pair is supplied through `Auth::provider()` with `aws_credential_types::Credentials`. Two commands set up the project: `cargo add anthropic --features aws` and `cargo add tokio --features macros,rt-multi-thread`.

One detail stands out across the families. Python is the only language whose secret option leaves out the word "access"; Ruby, TypeScript, PHP, Java, Go and C# all spell out "secret access key".